**A file listing that never has a second page**

One kind of Claude Files API list request always comes back as a single page with `next_page` set to `null`, so a pagination loop has no cursor to follow. Shared client code that adds `limit` or `page` to every list call must leave both off here, because neither can be combined with this kind of request. It is the lookup by known file IDs, made with `ids[]` query parameters.